**Moving between slides while presenting the pK-12 AI Fluency workshop**

While presenting the AI Fluency for pK-12 Train the Trainer deck on Claude Academy, a facilitator has a choice of how to get around the slides. One option is the keyboard, using the arrow keys. Another is clicking the buttons labeled Back and Next. The third is a menu, and its name is "Jump to section".